Following one external artifact invitation through Anthropic's Compliance API feed at `GET /v1/compliance/activities` means matching several activities: its creation, its acceptance, any role change and its withdrawal. One shared identifier ties them together, and it persists even when a member later re-invites the same email address, unless the invitation was accepted from an account with a different address. That identifier is the `claude_artifact_invite_id` field, found on `claude_artifact_invite_created` and on the accepted, role-updated and revoked activities for that invitation.